**Go/no-go criterion for an EFS launch**

*I run our release meetings and need a concrete gate. We're using a single Enterprise Frontier Safeguards user profile for the whole application on Claude Platform. What evidence should I ask for before customers' requests start flowing?*

Ask for new objects in your bucket, produced after test requests. On an Enterprise Frontier Safeguards (EFS) whole-application setup, real traffic should begin only after that verification.

The gate has a sequence. The user profile is approved first. The team then sends test requests, which, like every request on this path, carry the profile ID in the `anthropic-user-profile-id` header and go through the workspace with EFS on. Finally, someone looks in the bucket and confirms that new objects have appeared. Approval without that check isn't yet a go.